A ticketing platform for concerts has a TypeScript dashboard and a Go worker, and both ask for the Claude model list with a beta header. After the upgrade to the SDK versions for Claude API version `2026-10-21`, neither call matches its parameter type.

In the TypeScript SDK, `Anthropic.ModelRetrieveParams` and `Anthropic.ModelListParams` have no `betas` property. In the Go SDK, `ModelGetParams` and `ModelListParams` have no `Betas` field. Both services move to the beta Models methods, which do send beta headers:

```typescript
const page = await client.beta.models.list({ betas: [beta] });
```

```go
page, err := client.Beta.Models.List(ctx, anthropic.BetaModelListParams{
	Betas: []anthropic.AnthropicBeta{beta},
})
```

The Go params type becomes `anthropic.BetaModelListParams`. In both languages, the beta methods return `BetaModelInfo` in place of `ModelInfo`.